A connector, added to a Claude Tag Bundle in claude.ai, is the route for services whose authentication isn't an API key, a password or a private key. OAuth sign-ins and client secrets are examples of such methods. Adding a Bundle credential through the Claude Tag API (a beta for Claude Enterprise organizations only) is meant for the three secret kinds named above, so a service outside that group gets a connector instead.